**The Task 1 output of the initiating-coverage skill is saved as a Markdown file named after the company and the date, correct?**

Correct. The initiating-coverage skill, in the equity-research plugin of Anthropic's financial-services repository, tells Claude to save the Task 1 (Company Research) document as a Markdown file with this naming pattern:

```
[Company]_Research_Document_[Date].md
```

The illustrative example that the skill gives is:

```
Tesla_Research_Document_2024-10-27.md
```

The company name comes first, the fixed words `Research_Document` sit in the middle, and the date comes last before the `.md` extension, with underscores separating the parts. In the Tesla example the date is written as year, month and day, joined by hyphens.